**How to tell the Claude email mismatch is resolved**

A previously blocked person who clears claude.ai browser cookies, signs in through SSO, and arrives straight in the organization's workspace shows that the Microsoft Entra ID mapping correction worked. Continued failure despite updated emails points toward leftovers, namely rogue free orgs or ghost accounts holding wrong-email seats, and calls for clearing cookies and retrying. Admins of Claude Enterprise plans and Console organizations using SCIM should pair this login test with a spot check of the provisioning log, comparing several emails there against the SSO format.